Analytics chat on Claude's Enterprise plan takes either a typed question or a suggested prompt. Claude matches it to the closest supported query and runs that query against the organization's pre-aggregated usage data. The response has two parts: a chart, table, or stat card rendered in the conversation, which you can expand, drill into, and export, and a brief written summary of the key trend or numbers. Selecting one of the suggested prompt chips below the input box is the fastest way to see what's available.